A graduate trainee is asked to change the growth assumptions in an inherited valuation file. Every cell is in black text, so she cannot tell which numbers are safe to overwrite and which are calculations.

Anthropic's dcf-model skill, found in its financial-services GitHub repository, gives Claude a font color convention for discounted cash flow (DCF) models that solves this. All hardcoded inputs are written in blue text, all formulas in black text, and links to other sheets in green text. The skill lists three ways to get it wrong: making all text black, relying only on fill colors without changing font colors, and mixing up which cells are blue and which are black. Each of these leaves inputs indistinguishable from formulas, makes auditing impossible and violates the requirements of the xlsx skill, which the dcf-model skill uses for all spreadsheet operations.